**When Anthropic can't produce test tokens for a Claude Tag gateway check**

Connecting a gateway through Claude Tag's **Federated agent access** involves a connection check that relies on test tokens from Anthropic. If Anthropic is unable to produce those tokens, the check doesn't run, and the gateway is not the cause. Give it a few minutes and retry with **Run check and connect**. An admin can recognize this situation by the dialog text: "The check can't run right now. Try again later, or skip the check and record why."